The self-hosted Agent Proxy (public beta) limits Claude Code sessions' GitHub access through Anthropic when every runner in the environment meets two conditions: it registers through the proxy, and it doesn't use Anthropic-managed git, the git access that claude.ai sets up for a session. On runners configured that way, Claude's calls to the built-in GitHub tools, whose names begin with `mcp__github__`, fail. The exception is a call that starts or stops watching a pull request.